**`/model` in the Claude Code terminal**

`/model` switches the model that Claude Code uses when run in the terminal. It has a second effect to be aware of: the choice is also saved as the default. To make a switch that applies to the current session only, open the picker and press `s`.

```text
/model
```